Nkechi manages records for a brewery. She can't attach a 2002 inventory spreadsheet in Claude for Excel, and an encrypted report won't work with Claude in Word in her browser. Neither file has a tag her company restricts.

Both limits come with sensitivity label blocking, an Enterprise plan feature that keeps Claude from reading content with chosen Microsoft Purview sensitivity labels. It applies to members signed in with an account in the Claude organization. While the organization blocks at least one label, Office 97-2003 files and encrypted files cannot be attached in Claude for Excel, PowerPoint, and Word.

Under the same condition, encrypted documents in Word and Excel for the web are blocked, because Office for the web does not let Claude read the label. Nkechi should open the encrypted report in the Word desktop app. For the old spreadsheet, she needs a different file to attach.